The `metadata` parameter of Update Session (`POST /v1/sessions/{session_id}`), a beta Managed Agents endpoint in the Claude API, works as a patch, not a full replacement. A key set to a string is upserted, meaning added or overwritten, and a key set to null is deleted. Omitting `metadata` preserves what the session already has. With example key names, this body upserts `order` and deletes `draft`:

```json
{"metadata": {"order": "1234", "draft": null}}
```